Writers using a tabletop-campaign editor type slash commands such as `/ask opus` or `/ask haiku`, with no version number. The developer has been building IDs by gluing strings together, which is risky on Claude Platform: guessed or constructed model IDs cause API errors when they are wrong.

Each unversioned Claude family name resolves to exactly one model ID, so a fixed lookup in Python does the job:

```python
FAMILY_TO_MODEL = {
    "fable": "claude-fable-5-2",
    "mythos": "claude-mythos-5-2",  # verified organizations only
    "opus": "claude-opus-5-6",
    "sonnet": "claude-sonnet-5-6",
    "haiku": "claude-haiku-5-5",
}
```

The version numbers differ between families, with Opus and Sonnet at 5.6, Haiku at 5.5, and Fable and Mythos at 5.2, so no shared suffix works. The "mythos" entry carries a condition. Claude Mythos 5.2 is limited to verified organizations, and if the editor's organization is not verified, that entry should point to `claude-fable-5-2`.